**How to generate a spreadsheet with the `xlsx` Skill and save it (Python)**

This procedure uses Agent Skills in the Claude Messages API with the Anthropic Python SDK. Agent Skills are packaged instructions, scripts and resources that run through the code execution tool. `xlsx` is a pre-built Skill maintained by Anthropic, so its `type` is `anthropic`.

**1. Send the request.** Name the Skill in the `container` parameter and add the code execution tool, which every Skill requires.

```python
client = anthropic.Anthropic()

response = client.messages.create(
    model="claude-opus-5-6",
    max_tokens=4096,
    container={
        "skills": [{"type": "anthropic", "skill_id": "xlsx", "version": "latest"}]
    },
    messages=[
        {
            "role": "user",
            "content": "Create an Excel file with a simple budget spreadsheet",
        }
    ],
    tools=[{"type": "code_execution_20250825", "name": "code_execution"}],
)
```

**2. Collect the file IDs.** Each created file has a `file_id` inside a code-execution tool result block. Keep the items of type `bash_code_execution_tool_result` whose inner content is a `bash_code_execution_result`, then read the ID from each `bash_code_execution_output` block.

```python
file_ids = []
for item in response.content:
    if item.type == "bash_code_execution_tool_result":
        content_item = item.content
        if content_item.type == "bash_code_execution_result":
            for file in content_item.content:
                file_ids.append(file.file_id)
```

**3. Download and write to disk.** Two Files API calls are made per file. One fetches the metadata, which supplies the name, and the other fetches the content.

```python
for file_id in file_ids:
    file_metadata = client.files.retrieve_metadata(file_id=file_id)
    file_content = client.files.download(file_id=file_id)
    file_content.write_to_file(file_metadata.filename)
```

The metadata object also exposes `size_bytes`, which is useful if you want to log how large the workbook is next to its `filename`.